Delegation to AI is treated differently depending on what is handed over, according to Claude Academy's "AI Fluency for builders" course. Delegating implementation is usually safe. Delegating judgment is usually not. Both statements carry the word "usually", so they are general guidance for product people, designers and makers and not absolute rules. Delegation is one of the four competencies in the course's 4D Framework, alongside Description, Discernment and Diligence.